Each month, an account coordinator at a three-person agency prepares a summary for a client that sells cycling gear. The client is active on TikTok, Facebook, LinkedIn and Threads, and she needs to know which figures she can promise for each.

With Windsor.ai for Social Media, a Claude marketplace connector for organic social accounts, the reportable figures differ by platform. TikTok reports cover views, likes, comments, shares and follower changes. Facebook Pages and LinkedIn Pages share one set: impressions, reactions or likes, comments, shares and follower growth. Threads reports cover post views, likes, replies, reposts and quotes. Because the lists are not identical, she builds each part of the summary around its own figures, for example impressions for the two kinds of Pages and reposts and quotes for Threads, and asks Claude for those reports once the accounts are connected.